**How do I kill one of our organization's Claude API keys through the API?**

Short version: I have a key nobody should use anymore. Which endpoint shuts it off?

**Answer:** Use the Claude API's Revoke API Key endpoint. It is a POST request, with the ID of the key placed in the path:

```
POST /v1/organizations/api_keys/{api_key_id}/revoke
```

Revoking turns the API key off for good, and it can't be undone, so confirm that you have the right `api_key_id` before sending the request. Once the key is revoked, its `status` becomes `archived` and requests made with it are refused. One caveat applies to failures: if the call returns a 5xx error, the key might still work, and you should send the request again.